**Simple language migration compared with agentic code modernization**

Anthropic's Code Modernization Playbook distinguishes between simple language migration and a larger idea that it calls agentic code modernization.

Language migration appears among the hard choices that, according to the playbook, put IT and engineering organizations at a crossroads. One of those choices is whether to keep the lights on or spend engineering resources moving a codebase to Python or Java. The other two are whether to maintain or upgrade legacy systems, and whether to keep a battle-tested monolith or break it into microservices.

Agentic code modernization, the playbook says, "transcends simple language migration."

| Aspect | Simple language migration | Agentic code modernization, per the playbook |
|---|---|---|
| What changes | The language a codebase is written in | How an organization builds, maintains and evolves its software systems |
| How the playbook treats it | As something the agentic approach goes beyond | As a fundamental transformation |

The playbook rests its case for the wider approach on recent advances in agentic coding tools. These tools place powerful coding models directly inside development workflows. They offer deep awareness of a codebase and can securely edit files and run commands in the development environments a team already has. As a result, the playbook says, teams can take on modernization projects once judged too complex, too risky or too resource-intensive.

Its named example is Claude Code, which it described as using models like Sonnet 4 and Opus 4.1. Tools of this kind, by the playbook's account, grasp context across a whole codebase, keep critical business logic intact while code is migrated, and write comprehensive documentation for systems that had none.